A general manager wants to show a new scheduler how the plant is configured and checks first whether the hourly cost figures will be on the page. Under the storage rule in the Claude for Manufacturing config profile, they will not. Commercial rates live in an `MFG_*` variable or in the `## Plant rates` file and its private page. They never go in a file in a repo, a file copied between customers, or the setup file a teammate may be shown. Onboarding step 10 says where they go before asking for them.

The setup file carries the same lines with each value removed, so the scheduler sees each rate's state and nothing more:

```markdown
### Commercial rates

- **Labor rate:** confirmed - on the rates page - given by Pat Doyle, 2026-10-02
- **Downtime cost per hour:** not set - see gaps
```